**Q: In one turn Claude issued `left_click`, `list_tabs` and `switch_tab`. The click opened a tab. Which of the three results need a `browser_state` block?**

All three, assuming they succeed. In a batch from the browser use tool (`browser_toolset_20260801`), the block that reports tab state goes on the result of the call during which the change occurred. The tab opened during the click, so the `left_click` result carries the full `tabs` inventory and the `tab_opened` entry.

The other two are tab-management members, along with `new_tab` and `close_tab`. Each successful tab-management result needs its own block, which is that result's entire `content`. The `list_tabs` result therefore repeats the inventory even though the click's result just reported the same state, and the `switch_tab` result shows the newly active tab.